**I keep losing track of where my Claude Code transcript lives. Can a mod print the path whenever Claude finishes answering, without interfering with my existing hooks?**

Handle `classic.Stop`, the mod's name for the `Stop` settings hook event, which fires when Claude finishes responding:

```javascript
on('classic.Stop', async ($, e, next) => {
  $.ui.log('Transcript saved at ' + e.transcript_path)
  return next(e)
})
```

After each response, a dim line in the transcript gives the file's path. Because the hook returns `next(e)`, the event passes on, `Stop` hooks in your settings files still run, and nothing changes about how the turn ends.

On a Team or Enterprise login or a managed machine, the built-in guard skips `classic.` hooks in a mod you install by default.